**Once the product-legal setup interview finishes writing my profile, is that it? Am I stuck with whatever came out of it?**

No. The `cold-start-interview` skill of the product-legal plugin (the Product Counsel Plugin in Anthropic's claude-for-legal repository) tells Claude to close, after writing the practice profile, with a note headed "Your practice profile learns." The practice profile is the configuration file that holds your company's risk calibration, review framework and escalation rules. According to the note, it gets better as you use the plugins. The note sets expectations in two sentences: "Ten minutes of setup gets you a working profile. A month of use gets you one that reads like you wrote it yourself." The first version is meant to be usable, with refinement coming through use.